`anthropic.SkillParamsTypeAnthropic` is the `Type` value for an Anthropic-provided Agent Skill in the Anthropic Go SDK. It sits in an `anthropic.SkillParams` entry with a `SkillID` and a `Version`. The entry below selects `pptx`, used for creating presentations, at version `"latest"`. The slice of entries is passed through `OfContainers` on the request's `Container` field, and the request also needs a code execution tool.

```go
skills := []anthropic.SkillParams{
    {Type: anthropic.SkillParamsTypeAnthropic, SkillID: "pptx", Version: anthropic.String("latest")},
}
container := anthropic.MessageCreateParamsContainerUnion{
    OfContainers: &anthropic.ContainerParams{Skills: skills},
}
```